**A retry loop that keeps attaching the same token**

A generic retry loop may hold on to a credit token and attach it to every later attempt. For a token that came from a refusal in a message thread, only one redemption is possible under Claude Platform's fallback credit beta (`fallback-credit-2026-07-01`). Once a retry on another model has redeemed it, the loop should remove the token before sending anything more. A loop that doesn't will receive a 400 `invalid_request_error` saying `fallback_credit_token: has already been redeemed; retry without it`.